**Q: I'd love the Clinical Trial Forecast waterfall to show each biological mechanism separately. Claude can break one adjustment into several bars for clarity, can't it?**

It can't. The skill's `sim_finalize.md` prompt (anthropics/life-sciences) forbids splitting one parameter into several bars or adding a bar for a mechanism the parameter sheet prices inside another. `effect_waterfall.png`, which opens the report, starts at the reported phase 2 effect. It then shows one bar per adjustment the sheet actually applies, in the order the model applies them, reaches the median true phase 3 effect, and ends with the observed effect conditional on success. The model's medians are used so the bars sum to the true-effect median. The design's detectable difference and the 80%-joint-win threshold are drawn as horizontal reference lines.